After weeks of listing pros and cons, a freelance translator still has not decided whether to drop her largest client, who pays late, and take on several smaller ones. More analysis is not what she lacks. She needs one course of action and somewhere to begin.

The Genius Council plugin, made by Lex from SigmaStudioz and listed in the Claude marketplace, is described as closing on that kind of result. It puts a real decision to ten named problem-solving habits, its council members, and according to its listing "the answer ends with one recommendation, its first step and a tripwire." Those are three items: a single recommendation, the first step of that recommendation, and a tripwire to go with them. She would supply the decision and her numbers, read the members' takes and disagreements, and find these three items at the end.